**I'm new to Claude, and my company uses Microsoft Foundry hosted on Azure. Which models there can work out on their own when a question needs reasoning?**

Seven models can. The feature is called adaptive thinking: Claude judges each request and chooses whether to think and how much, with no token budget for you to set. On Microsoft Foundry (hosted on Azure), it is available through the Messages API for three Opus models, three Sonnet models and one Haiku model:

1. Claude Opus 5.5
2. Claude Opus 5
3. Claude Opus 4.8
4. Claude Sonnet 5.6
5. Claude Sonnet 5.5
6. Claude Sonnet 5
7. Claude Haiku 5.5

To ask for it explicitly, include this field in your request body:

```json
{
  "thinking": {"type": "adaptive"}
}
```